The update-notification pattern in `marketplace-considerations.md` (command-development skill, plugin-dev plugin, anthropics/claude-plugins-official) has a Claude Code slash command compare its own version with the latest one, if that is available. A mismatch triggers a notice with both versions, a summary of changes, the update command and a release notes link, after which the command carries on. The plugin name and link are placeholders.

```markdown
Current version: 2.1.0
Latest version: [check if available]

if [ "$CURRENT_VERSION" != "$LATEST_VERSION" ]; then
  📢 UPDATE AVAILABLE

  New version: $LATEST_VERSION
  Current: $CURRENT_VERSION

  What's new:
  - Feature improvements
  - Bug fixes
  - Performance enhancements

  Update with:
    /plugin update plugin-name

  Release notes: https://releases.example.com/v$LATEST_VERSION
fi

[Command continues...]
```